**Worked example: cache-read costs on Claude Fable 5.1**

Anthropic's changelog gives two pricing facts for Claude Fable 5.1 and Claude Mythos 5.1. The listed price of $10 / $50 per million tokens matches what Claude Fable 5 costs. The price of cache reads, by contrast, dropped to $0.25 per million tokens. A cache read happens when a request reuses content that was cached earlier. The $0.25 rate belongs to these two models, and cache-read prices differ from model to model.

**The scenario.** A coding agent running on Fable 5.1 keeps 400,000 tokens of project material cached and reads all of it on each of 50 requests.

**Step 1: check the fit.** Both models have a context window of 1M tokens by default, so 400,000 tokens take up 40 percent of it. Output has its own ceiling of 128K max output tokens.

**Step 2: count the tokens read from cache.** Multiplying 400,000 tokens by 50 requests gives 20,000,000 tokens, or 20 million.

**Step 3: apply the rate.** Twenty million tokens at $0.25 per million come to $5.00.

**Step 4: find the cost per request.** Each read of 0.4 million tokens costs $0.10.

The $5.00 covers cache reads only, and the other tokens in those requests are not counted in it. The same arithmetic holds for Mythos 5.1, because the cache-read rate and both token limits are identical on the two models.